**Q: A supplier's patent indemnity carves out a few situations, and I can't tell whether that's normal. Which carve-outs does Anthropic's IP clause review consider ordinary, and does that hold in Europe?**

The `/ip-clause-review` skill in the claude-for-legal repository's ip-legal plugin names three standard US exclusions from a patent indemnity: combinations, modifications, and user supply of the accused features. It calls these standard for the US specifically. On Europe it is more cautious, saying that the interaction with EU patent law and the UPC is still developing. Patent indemnity exclusions are one of the items Claude is told to flag in the memo's jurisdiction note whenever an agreement implicates them.